Across a dozen client repositories, a consultant named Elise keeps making the same change: she opens each one in Claude Code and selects brief replies again, because her earlier choice didn't follow her.

She has been picking an output style, the instructions for Claude's tone and response format, through the `/output-style` command or a menu. Those save to `.claude/settings.local.json` at the local project level. To make a style her default across projects, she sets `outputStyle` in `~/.claude/settings.json`:

```json
{
  "outputStyle": "Concise"
}
```

A project's own settings files take precedence over this value. If one repository's settings specify `Explanatory`, that repository uses Explanatory despite her default. When a project seems to ignore the value in `~/.claude/settings.json`, its own settings files are the place to check.